Claude Models on Google Cloud (Anthropic managed) follows a Sealed Safety Data retention period of up to 28 days under Enterprise Frontier Safeguards (EFS), which is in beta. The period begins when the customer sends the request, and during it the data stays in a bucket in the customer's own cloud account. Sealed Safety Data consists of prompts, responses, and model reasoning, encrypted in Anthropic's format for automated safety monitoring.